A developer at a revenue-cycle company is building an automated claim workflow. He worries that one awkwardly named dressing in a supply record could send the agent into search after search and stall the whole encounter.

The procedure-coding skill in Anthropic's anthropics/healthcare repository limits this. It states that "One or two searches per item is sufficient." If the right code is not in the first results, the skill tells Claude to refine the query once with more specific wording from the note. After that Claude commits to a code or moves on, and it is told not to loop on the same item.

For the dressing, Claude runs `search_codes`, the HCPCS Level II search tool, and retries once with the record's more specific wording if needed. When nothing matches and Claude cannot confidently propose a code, the skill's output step has it omit the service rather than guess.